Workspace updates in anthropic-sdk-python, Anthropic's Python SDK, gained the error code `user_profile_cleared` on 2026-11-30, and the Admin API gained `api_key_requester_unconfirmed` that day; both came with release 2.15.0. Ten days before, on 2026-11-20, release 2.12.0 had introduced a code for image dimensions that are too large, named `image_dimensions_too_large`.